**I figure the safest choice is to send every request to the top-tier model, even the easy ones. The only downside is a slightly bigger bill, right?**

No, cost is only part of it. Anthropic's guide "Building effective AI agents" warns that running a simple task through a premium model is wasteful, and that it is also slower and more expensive at scale. When you process hundreds or thousands of requests, the guide says, those differences compound quickly. It describes a performance spectrum that runs from models optimized for the most complex reasoning tasks down to models designed for high-volume, straightforward applications, so you can match each use case to the appropriate level of capability.